Writing a command-line helper for her game studio, Aisha wants a user to type one value and get back a specific message from Anthropic. She isn't sure which value to ask for or where it belongs in the request.

The helper needs Get Review Notice, a beta Compliance endpoint of the Claude API that reads a single review notice, which is a message from Anthropic about an organization or its review cases. The endpoint has one path parameter, `notice_id`. It is a string holding the ID of the notice, and notice IDs have the form `rvn_...`. The value goes at the end of the URL path:

```
GET /v1/compliance/review/notices/{notice_id}
```

So Aisha prompts for the `rvn_...` ID and substitutes it for `{notice_id}`. Her helper authenticates with an Admin API key that has the `read:compliance_review_cases` scope, which can call this endpoint.